By default, Anthropic's iMessage plugin for Claude Code keeps its `access.json` file and its pairing state in `~/.claude/channels/imessage`. A user who wants them in another directory sets `IMESSAGE_STATE_DIR`. A user who wants access decided by `access.json` alone, with runtime pairing turned off, sets a different environment variable, `IMESSAGE_ACCESS_MODE`, to the value `static`.